One timeout value for all routes is not enough when you expose self-hosted Claude Managed Agents outside a Kubernetes cluster. Most traffic calls for 2 minutes, while Git traffic calls for 10, so the front end needs a separate rule keyed to the path pattern `^/cma-[a-z]+/git/`. Response buffering must be off, and caching is never allowed. The place to configure all of this is the TLS-terminating load balancer or ingress ahead of the Service named `cma-server`, and both durations are its read timeouts.